Remediation Assist is the fix agent in the Checkmarx application security platform, with reasoning powered by Claude. It takes a vulnerability that has been prioritized and turns it into a fix ready for review. The benefit stated in Checkmarx's Claude Marketplace listing is that developers spend less time writing patches from scratch.